**Troubleshooting: "I can't find the lesson I need" in the Vertex AI course**

Several topics in the Claude Academy course "Claude with Google Cloud's Vertex AI" have similar names in different modules. The entries below sort them out.

**Looking for how tools are defined.** Three modules mention tools. "Tool use with Claude" has lessons on tool functions, tool schemas, handling message blocks, sending tool results, multi-turn conversations with tools and using multiple tools. "Defining tools with MCP" is a different lesson, found in the Model Context Protocol (MCP) module. "Agents and tools" is part of the Agents and workflows module.

**Looking for a specific tool.** The batch tool, tools for structured data, the text edit tool and the web search tool are all taught in "Tool use with Claude".

**Looking for "Defining prompts".** That lesson and "Prompts in the client" are MCP lessons. They sit with MCP clients, project setup, the server inspector, implementing a client, defining resources and accessing resources. Advice on writing prompts is in "Prompt engineering techniques", which covers being clear and direct, being specific, structure with XML tags and providing examples.

**Looking for inspection.** "The server inspector" is in the MCP module, while "Environment inspection" is in Agents and workflows. The latter module also covers parallelization, chaining and routing workflows, and its last lesson compares workflows with agents.